`github_repository` is the session resource type in Claude Managed Agents (beta) that mounts a GitHub repository into the session's sandbox, where the agent can clone it and read its files. Pull requests are handled by a second piece: the GitHub MCP server, which is declared on the agent itself. The repository mount is chosen per session, while the MCP connection belongs to the agent definition.

```python
resources = [
    {
        "type": "github_repository",
        "url": "https://github.com/org/repo",
    },
]
```